Hana maintains a set of Claude Code skills and project instructions for a team of Windows users at an engineering office. Several of the shell commands in them contain doubled backslashes. Before the team updates, she wants to know whether those commands deserve a second look and what the update brings in return.

They do. On Windows, Claude Code 2.1.340 changed how Bash commands treat backslashes, to match Git Bash. The changelog advises checking skills and instructions for commands with two backslashes in a row, so Hana searches her files for this sequence and reviews each match:

```
\\
```

The same release improved memory use on Windows by about a quarter for each session. It also improved how quickly hooks start on Windows with Bedrock, Vertex and Foundry.